**Do workspace limits have to sum to the organization limit?**

*Planning limits for four Claude Platform workspaces. Should I slice our organization limit into four exact pieces? And what does a fifth workspace get if I never configure it?*

Exact slices aren't required. Workspace limits can add up to more than the organization's limit, but the organization-wide limit always applies. If you give each of your four workspaces half of the organization's rate limit, for example, their combined traffic is still held to the organization's limit rather than twice that.

The unconfigured fifth workspace is neither unlimited nor blocked. When workspace spend or rate limits are not set, they match the organization's limits. Set an explicit limit on it if you want it kept lower.